**What happens to a refused Claude API request if my C# code has nothing special configured?**

It stops. The response comes back with `StopReason` set to `"refusal"`, and no other model serves the request. Refusal fallbacks, the feature that lets a different model take over after a decline, are opt-in.

The Anthropic C# SDK offers two ways to opt in. Server-side fallbacks use the `Fallbacks` property and the `server-side-fallback-2026-07-01` beta on the beta messages call, and they are documented only for the Claude API and Claude Models on Google Cloud (Anthropic managed). On other platforms, you add a `BetaRefusalFallbackHandler` to the client's `Handlers`, which a `claude-sonnet-5-5` request that sends `between_tools` can't use.